A QA engineer copies an automation entry from a colleague's Claude Code setup and adapts it for her Windows machine. The script exists in the project, but the path that gets run begins at `\.claude\hooks\` with the project folder missing from the front.

Her entry is a command hook with `"shell": "powershell"`, and the command spells the project root as the bare `$CLAUDE_PROJECT_DIR`. That spelling must not be used in a PowerShell hook. PowerShell resolves it to `$null`, which leaves the script path without its project-root prefix.

The fix is to write `${CLAUDE_PROJECT_DIR}` or `$env:CLAUDE_PROJECT_DIR` in the shell-form command instead:

```json
{
  "type": "command",
  "shell": "powershell",
  "command": "& \"$env:CLAUDE_PROJECT_DIR\\.claude\\hooks\\check.ps1\""
}
```

She should keep the path in double quotes, since PowerShell doesn't expand variables inside single-quoted strings.